A computational biologist preparing for a design review wants to know how a pile of generated protein sequences gets narrowed down, and what documents she will have in hand. The declared use case template in the Binder Gauntlet guide (Anthropic's anthropics/life-sciences repository) lists the screening steps that the program's model carries out.

It refolds each candidate binder with structure-prediction programs. It filters and clusters the candidates on the programs' interface confidence and on agreement with the design model. It runs the same screen on public control sequences. It profiles each design's sequence liabilities and surface properties against public reference proteins.

Three written outputs follow: a panel of designs with per-design scores, a validation and developability dossier, and a report of what was done and what was not checked. The template says results feed internal design reviews and the choice of constructs for expression.